**Worked example: a dropdown that will not open in `browser-use-demo`**

Suppose a developer is running the Browser Automation Demo from Anthropic's claude-quickstarts repository, a containerized reference in which Claude operates a web browser through Playwright. The task involves a menu that opens when the cursor rests on it, and the actions are failing.

1. **Pick the action.** The developer looks for a way to move the cursor without clicking. In this demo that is `hover`, which the README describes as similar in function to `mouse_move` for triggering hover states.

2. **Pick the target.** `hover` accepts either `ref` or `coordinate`. A `ref` identifies a page element, and `read_page` returns the DOM tree with refs. The README's position is that `ref` gives reliable element-based targeting and removes the need for cursor tracking, which is why it calls `cursor_position` less relevant for browser automation. The developer uses the menu's `ref`.

3. **Watch what happens.** When actions fail, the README suggests checking the browser view. In this example nothing is visible, so the developer follows the advice for that problem: confirm that port 6080 is accessible, refresh the NoVNC page (NoVNC provides visual access to the browser), and make sure Docker has enough resources allocated. The refresh brings the picture back.

4. **Consider the website.** The menu still does not open. Some websites may have anti-automation measures, the README warns, and it recommends testing functionality on simpler websites first. The developer tries a simpler site to see whether `hover` works there before returning to the original page.